**An endpoint says it requires `read:plugins`. Is that literal, or do other scopes count?**

Other scopes count. Wherever a Claude Enterprise Plugins API endpoint calls for `read:plugins`, a key with `read:org_audit` (the read-only security-audit scope) or `read:compliance_org_data` (the Compliance API's organization-metadata scope) is accepted too.

The substitution has two limits. First, neither alternative grants marketplace validation, the check you run on marketplace content before connecting it, so that still takes `read:plugins` or `write:plugins`. Second, `read:compliance_org_data` opens the `GET` endpoints only while the Compliance API is on. `write:plugins` is no substitute for reading: it grants no `GET` access.